The owner of a hardware shop is writing a script that prints orders as PDFs. Item, quantity, price and total have to line up in columns, and he is unsure how to place them.

The PDF skill reference in Anthropic's anthropics/skills repository builds table-like content with pdf-lib, a JavaScript PDF library, by drawing each cell as text at a computed position:

```javascript
const items = [
    ['Item', 'Qty', 'Price', 'Total'],
    ['Widget', '2', '$50', '$100'],
    ['Gadget', '1', '$75', '$75']
];

let yPos = height - 150;
items.forEach(row => {
    let xPos = 50;
    row.forEach(cell => {
        page.drawText(cell, { x: xPos, y: yPos, size: 12, font: helveticaFont });
        xPos += 120;
    });
    yPos -= 25;
});
```

The x position grows by 120 for each column and returns to 50 on every row, while y drops by 25 for each new row. Positions near the top are computed from the page height given by `page.getSize()`, as with `height - 50` for the title. `helveticaFont` is the embedded `StandardFonts.Helvetica` font.